**Checklist: retrofitting the advisor tool onto an agent already in production**

Use this list before enabling Claude's advisor tool, a beta feature (header `advisor-tool-2026-03-01`) that lets the model running your agent, the executor, consult a higher-intelligence advisor model. The items apply to the Messages API.

- **Classify the workload.** The tool carries a built-in description that encourages a call near the start of complex tasks and at points of difficulty. A research agent typically needs nothing more.
- **Steer coding agents explicitly.** Executors tend to under-call the advisor on coding tasks without system-prompt guidance. For steady timing and roughly two to three calls per task, put Anthropic's suggested timing block at the front of the executor's system prompt, follow it immediately with the block on treating advice, and keep other mentions of the advisor below both.
- **Audit context editing.** If the agent uses `clear_tool_uses`, note that it is not fully compatible with advisor tool blocks. If it uses `clear_thinking`, a `keep` value other than `"all"` causes misses in the advisor-side prompt cache. Those misses raise cost and leave advice quality unchanged.
- **Recheck the client-tool path.** The executor may request one of your tools while an advisor call is pending in the same turn. That response ends with `stop_reason: "tool_use"`, not `"pause_turn"`. Send the `tool_result` blocks, and the advisor runs at the start of that next request.
- **Keep batch jobs as batch jobs.** Batch processing supports the advisor tool. Each batch item reports its own `usage.iterations`, the array in which `advisor_message` entries are billed at advisor rates and `message` entries at executor rates.